About 25 seconds is the ceiling for each connector call when Claude for Manufacturing adapts an existing CAD model into a new document. Inspection calls carry `readOnly: true`, output comes only through `print()`, scripts use `run(context)`, and the Design workspace must be the active one. These behaviors are not particular to the prior-model procedure in `adapt-prior-model.md`; the procedure inherits them because it works through the adapter surface set out in `cad-adapter.md`.